Before choosing any monitoring vendor, the creator of a knitting-pattern explainer simply wants timing records for Claude calls to show up in the terminal. The Anthropic TypeScript SDK works with OpenTelemetry, whose `ConsoleSpanExporter` prints each span (a record of one operation) to the console. The exporter goes into a `SimpleSpanProcessor`, and the processor goes into the `spanProcessors` array of a `TracerProvider`:

```typescript
import { trace } from "@opentelemetry/api";
import {
  ConsoleSpanExporter,
  SimpleSpanProcessor,
  TracerProvider,
} from "@opentelemetry/sdk-trace";

const provider = new TracerProvider({
  spanProcessors: [new SimpleSpanProcessor({ exporter: new ConsoleSpanExporter() })],
});
trace.setGlobalTracerProvider(provider);
```

Note the shape of the processor's argument: it is an options object, and the exporter is its `exporter` property. Register the provider before the first call that should be traced, then send requests such as `client.messages.create` with `claude-opus-5-6` as usual.